**Prompt review: an M&A diligence request for Claude Cowork**

An associate wanted Claude Cowork to review a connected data room, flag the material issues and draft a diligence summary with every line cited. The first draft read:

```
Go through the data room and summarize the important terms in all the documents.
```

*Comment 1: sort before extracting.* The draft treats every file alike. Asking Claude to categorize documents by type first confines extraction to the material contracts, which keeps noise from burying the issues list.

*Comment 2: name the provisions.* "Important terms" invites an exhaustive index. Change-of-control, assignment and consent are the terms a deal triggers, and listing them produces an index the team can act on.

*Comment 3: demand citations.* Nothing in the draft asks where a finding came from. A citation to document and section on each entry lets the deal team click through and check it before it reaches the summary.

The revised prompt addresses all three comments:

```
Read every document in the connected data room. Categorize each by type, then for the material contracts extract counterparty, term, change-of-control, assignment, and consent provisions. Flag the material issues and draft the diligence summary with a citation back to the source document and section for every entry.
```

*Two optional additions.* Appending "flag anything you're not confident about" shows which entries deserve verification first. A prior diligence summary that the team likes, placed in the working folder, gives Claude a structure and set of headings to match.